A runbook at a subtitle-timing tool company says, "First time only: set review files to last 3,650 days." A teammate proofreading it asks whether "first time only" is right.

It isn't, for the Terraform setup of customer-owned storage on Amazon S3 in Enterprise Frontier Safeguards (beta). The variable `review_expiry_days` sets the number of days after which Safety Case files and the team's responses expire, and any apply that omits it goes back to the default of 2,555 days. Because a new number also applies to files already in the bucket, falling from 3,650 to 2,555 can expire older files and remove earlier versions.

The corrected line reads, "Pass `review_expiry_days` with the value 3,650 on every apply." In the CloudFormation template, the same setting is named `ReviewExpiryDays`.